**Briefing: next steps for the Anthropic and Pratham partnership**

**Background.** Pratham, one of the world's largest education nonprofits, worked with Anthropic on the Anytime Testing Machine (ATM), a Claude-powered system that grades practice exams and returns individual feedback. Anthropic's customer story on Pratham reported that the partnership was already expanding and described three lines of future work, each with a different level of commitment.

**Committed support.** Anthropic was to support Pratham's Tech in TaRL initiative. TaRL stands for Teaching at the Right Level, and the initiative is an AI-powered teacher support system. A randomized controlled trial was planned for it, covering several thousand students. The trial was described as planned, and no results were reported.

**Under exploration.** Two further topics were being explored by both organizations. One was educational digital public infrastructure, including knowledge graphs. The other was geographic expansion, with Kenya, Rwanda, and communities across the Global South named as destinations.

**Pratham's own goal.** Over three years, Pratham aimed to grow the ATM into a learning and credentialing engine. It would recognize competencies that learners gain through non-linear pathways, and learners worldwide would be able to use it.

**How to cite these items.** Tech in TaRL is the item that Anthropic said it would support. The infrastructure work and the move to new countries were joint explorations. The credentialing engine was a three-year target set by Pratham.